A security reviewer is signing off on a team's plugin marketplace checks. She asks what happens when the Claude Code command-line tool starts to accept a new way of saying where a plugin comes from, and whether someone must then rewrite the safety rules.

In the `validate-plugins` GitHub action from `anthropics/claude-plugins-community`, the safety rules are called invariants. They are a static set of security and policy checks, numbered I1 to I11 and run in step 11, that are intentionally stricter than the canonical schema. The invariants are shape-agnostic: they apply to whichever fields are present on a marketplace entry's `source`. As a result, new source kinds added by the CLI are hardened automatically. Invariant I9 shows the pattern, since it forbids shell metacharacters in all string fields under `source` rather than in a fixed list of fields.